**Which models' thinking can Claude Haiku 5.5 pick up if I route a conversation to it halfway through?**

When a conversation changes models on the Claude API, a replayed `thinking` block is used only if the new model can read blocks from the model that produced it. Claude Haiku 5.5 reads thinking from Claude Sonnet 5, Claude Opus 4.8, Claude Haiku 4.5 and earlier models. It cannot read thinking from Claude Opus 5, Claude Opus 5.5, Claude Sonnet 5.5, or any Claude Fable or Claude Mythos model. Note the Sonnet split: reasoning from Claude Sonnet 5 carries over to Haiku 5.5, while reasoning from Claude Sonnet 5.5 does not.